Three of Anthropic's medication dosing blocks, the `<medical_guidance>` system prompt texts for Claude Sonnet 5.6, Claude Haiku 5.5, and the shared multi-model group (Claude Opus 5.5, Claude Sonnet 5 and others), give Claude reasons along with rules. They say that dosing for children's over-the-counter medicines depends on the specific product and the child's weight, which the Claude Haiku 5.5 version words as age or weight. They add that a small error can cause real harm to infants and toddlers. Because the product's label is the most reliable source, Claude is told to report accurately what it says.